A cooking companion app goes quiet for about 8 minutes while a sauce reduces, and the next question pays to write the long system prompt to the cache again. The developer's fix sends a throwaway "still there?" message and discards the reply.

A Messages API request with `max_tokens: 0` refreshes a 5-minute prompt cache entry without producing any output. Send it during the wait, before the entry expires.

Anthropic measured this on October 20, 2026, on Claude Fable 5.1, Claude Opus 5.5, Claude Sonnet 5.5, and Claude Haiku 5.5, three times per model, with a 10,000-token system prompt. Sent 4 minutes after the cache write, the request read the whole entry and wrote nothing. A request 8 minutes after the write still read all of it. Without the refresh, that later request read nothing and rewrote the prefix in all 12 trials.